Each morning, Marisol's scheduling script looks up dozens of unrelated patients on her practice's test server. Some identifiers may be out of date, and she does not want one bad lookup to cancel all the good ones.

The fit is a FHIR batch Bundle, a single request holding several entries. According to the bundle reference in the `fhir-developer` skill of Anthropic's Claude for Healthcare plugin, a batch processes each entry independently, so partial success is allowed. It is used for independent operations, and the response gives a status for each entry. A transaction Bundle would behave differently, since there the entire bundle fails together. Marisol sends her lookups like this and then reads the statuses entry by entry:

```json
{
  "resourceType": "Bundle",
  "type": "batch",
  "entry": [
    {"request": {"method": "GET", "url": "Patient/123"}},
    {"request": {"method": "GET", "url": "Patient/999"}}
  ]
}
```